**What "ZDR: not eligible" means for Claude batches**

*Saw that label attached to batch processing. What's ZDR, and why don't batches qualify?*

ZDR is short for zero data retention. Claude's Message Batches API, which you call at `/v1/messages/batches`, is not eligible for it, and the reason lies in how batches work. A batch is processed asynchronously: you submit many Messages requests, then come back later to collect the results. That pattern requires storage on the server, for inputs as well as outputs. Batch processing carries a 29-day retention period, keeping request and response data for up to 29 days after the batch is created. You can delete a batch once it has been processed, but the endpoint's status for zero data retention is still not eligible.